**Printing Claude's text as it arrives (Ruby)**

*Ruby CLI, Claude API. Want words on screen while the reply is still being generated. Shortest way?*

Open a stream with `client.messages.stream` and loop over its `text` helper. In the Claude API Ruby SDK, `stream.text` yields the reply's text piece by piece, so you can print each piece without inspecting event objects yourself.

```ruby
stream = client.messages.stream(
  model: :"claude-opus-5-6",
  max_tokens: 64000,
  messages: [{ role: "user", content: "Write a haiku" }]
)

stream.text.each { |text| print(text) }
```

Run this loop while the stream is fresh. After the stream has been consumed, for instance by `stream.accumulated_message`, the `text` helper has nothing left to yield.